**Claude API account sign-in under a managed profile**

The Claude API account sign-in is the **Use your Claude API account** screen in Claude Desktop 3.1623.1 or later, where a user on a device with no Claude Desktop configuration clicks **Sign in with Claude Console** or enters an API key. When a managed profile (an MDM profile, a registry policy, or the root-owned configuration file on Linux) later manages that device's configuration, the app ignores any configuration that this sign-in saved. The profile takes effect at the app's next launch.